Latency targets phrased like "p90 under 10 s" carry two instructions for work on a Claude API application. The wording supplies the metric to improve and the percentile at which to read it; p90, the 90th percentile, is the wait that nine tasks in ten come in under. Work begins with the changes that move that metric. Each result is then reported plainly as meeting the target or missing it, and that verdict is possible only when enough tasks were timed to show p90. After one result meets the target, going further is the developer's call.